An Anthropic OpenTelemetry destination, an OTLP/HTTP endpoint owned by an organization, can be set not to receive traces while still retaining the rest of its settings. Whether it receives traces is reported as a true or false value. Terraform users read this flag through the Anthropic Terraform provider, where the `anthropic_beta_telemetry_destination` data source exposes it as the Boolean `enabled` in the `traces` block, written `traces.enabled`.